Two federation rules in Nadia's organization have nearly identical names, and she is trying to work out how their matching criteria differ. So far she has been asking colleagues what they remember configuring.

She can compare the rules themselves by calling List Federation Rules, `GET /v1/organizations/federation_rules` in the Claude API's beta organization API, and reading each rule's `match` object. In the endpoint's example response, `match` holds four fields: `audience`, `claims`, `condition` and `subject_prefix`. Of these, `claims` is an object whose values are strings. The example shows placeholder values:

```json
"match": {
  "audience": "audience",
  "claims": {
    "foo": "string"
  },
  "condition": "condition",
  "subject_prefix": "subject_prefix"
}
```

Nadia places the two `match` objects side by side and compares them field by field. Her request needs an OAuth access token with the `org:admin` scope, since Admin API keys are not accepted.